Environment variable expansion is a Claude Code feature for `.mcp.json`, the file in a project's root that defines MCP (Model Context Protocol) servers shared with a team. It lets a server entry reference an environment variable in five places: the `command`, `args`, `env`, `url`, or `headers` value. A team can then check one configuration into version control while each member supplies machine-specific paths and sensitive values, such as API keys, from their own environment. In a remote server's `url` and `headers`, certain credential variables such as `ANTHROPIC_API_KEY` read as empty instead of expanding.